The Stop hook of the Ralph Loop plugin for Claude Code is a bash script, stored in the plugin as `hooks/stop-hook.sh`. It intercepts Claude's attempts to exit a session and feeds the same prompt back, which is how the plugin builds its iterative loop inside the current session. On Windows, this script has a dependency: the plugin's README states that it requires Git for Windows to run properly.